**Worked example: finding the ID of an Anthropic-published plugin (Python SDK)**

An admin wants a pipeline to roll an Anthropic-published plugin out to several Claude Tag Bundles, the objects that load plugins into Claude's Slack sessions. The pipeline needs the plugin's `plugin_` ID, but the Plugins API doesn't list Anthropic's plugins. The Claude Tag API (beta, Claude Enterprise organizations only) reveals the ID through a before-and-after comparison.

The admin picks a Bundle that should run the plugin anyway. That choice matters because an added plugin runs code: its hooks and MCP servers execute in the sessions using that Bundle.

```python
import anthropic

client = anthropic.Anthropic()
bundle_id = "capp_011CZkZjLP1cWxj5EtMmdgbq"

before = client.beta.organization.claude_tag.bundles.plugins.retrieve(bundle_id)

input("Add the plugin to this Bundle in claude.ai, then press Enter")

after = client.beta.organization.claude_tag.bundles.plugins.retrieve(bundle_id)

for plugin_id in after.plugin_ids:
    if plugin_id not in before.plugin_ids:
        print(plugin_id)
```

The first `retrieve` captures the starting list. The admin then adds the plugin in claude.ai, and the second `retrieve` exposes the entry that wasn't there before. That printed ID works with the other Bundles too, so the manual step happens once.

For each remaining Bundle, the pipeline reads that Bundle's own list, adds the ID, and calls `client.beta.organization.claude_tag.bundles.plugins.update` with the full result in `plugin_ids`. It must not send the first Bundle's list to the others, since an update overwrites the whole list and removes anything omitted. Each update can also end a running session in a channel that uses the Bundle and begin a new one in its place.